The Skills Over MCP Working Group counts both reference implementations and documentation as part of its scope within the Model Context Protocol (MCP) project. Its reference implementations are SDK components and reference servers that demonstrate patterns for skill discovery and consumption. Its documentation consists of specification sections and guidance on authoring, discovering, and consuming skills.